**Q: We're rolling out Claude Desktop on 3P against Claude Platform on AWS. Our network team locks everything down and we also use PrivateLink. What do they have to open?**

Two things matter. First, your firewall must allow the inference provider hosts for Claude Platform on AWS, the Claude API that Anthropic operates and bills through your AWS account. Anthropic lists these hosts by provider, so give your network team the entries on the **Claude Platform on AWS** tab under Inference provider hosts.

Second, because you use AWS PrivateLink, turn on private DNS for the endpoint. Once private DNS is on, Claude Desktop reaches your PrivateLink endpoint at the same address.